More than 165,000 members and more than 1,200 employers was the December 2025 count for an insurer profiled by Anthropic on November 10, 2026. On the funding side, that profile reported a Series B round of $150M, which valued the company at $1.275B. Both sets of figures describe Curative, a company that sells health insurance to employers and runs agents built on Claude.